Running the following Homebrew command on macOS installs the `jdtls` binary:

```
brew install jdtls
```

Linux users obtain the same binary from their package manager instead. That binary, together with a Java Development Kit (JDK) at version 17 or newer, makes up the prerequisites for Java LSP (Eclipse JDT.LS), the plugin that integrates the Eclipse JDT Language Server with Claude Code.